**Now that I've discovered hooks in Claude Code, I'm tempted to turn every line of our style guide into a hook or deny rule. More enforcement is better, isn't it?**

It usually isn't. Hooks (things of yours that Claude Code runs at fixed points in Claude's loop) and deny rules (permission rules that block a tool call) each carry two costs: every one of them will sometimes fire when it shouldn't, and every one needs a maintainer. That holds whether the rule is personal, committed to the repo, or set for the organization.

Forty is a useful warning sign. At that count, most entries are probably preferences that Claude could have weighed by itself. Reserve enforcement for rules with zero exceptions, like never reading `.env`, and leave something like `Prefer named exports` in `CLAUDE.md`.